# Troubleshooting: `/stats` in standard Claude Desktop counts sessions that aren't in the list

**Symptom.** A user works in both Claude Desktop on third-party (3P) and standard Claude Desktop, the mode with a claude.ai sign-in. In the standard mode, `/stats` in **Code** reports more usage than the listed sessions explain.

**Cause.** Each mode lists only its own Code sessions, yet the transcripts share one folder. **Code** in both modes and Claude Code in the terminal all store them in `~/.claude/`. Each mode counts usage by reading the transcripts there, so the standard mode's `/stats` figures cover both modes and the terminal.

**Other effects of the same sharing**

- Skills, plugins, hooks, permission rules, trusted folders, and MCP servers are part of Claude Code's setup in `~/.claude/` and `~/.claude.json`. **Code** in either mode and the terminal use the same setup.
- MCP server sign-ins made in **Code** go into Claude Code's own credential store, which the three also have in common.
- Claude Code in the terminal can resume a session begun in either desktop mode. The earlier conversation is then sent to the provider that the terminal uses.

**Can a setting separate them?** No configuration key relocates `~/.claude/`, `~/.claude.json`, or `~/Claude/`. Turning on the migration to Claude Enterprise leaves all three shared as well; with it on, standard Claude Desktop additionally copies the migrated data. The locations are in the home directory, so a different OS user account has a separate set.